A developer of a real estate listing generator has entered his Azure key details in the Claude Console. Before tying production data to the key, he wants to test the setup.

Claude Platform has a check for this. After adding an Azure Key Vault key as a customer-managed encryption key (CMEK), he finds it in the **Encryption keys** list on the Data retention page and clicks **Verify** next to it. **Connected** means the check passed. **Connection failed** means it did not, and the Troubleshoot CMEK guide covers the fixes.

One known cause of failure is a missing organization tag: verification fails unless the key carries `anthropic-org-<ORGANIZATION_UUID>=true`, with the Anthropic organization ID in lowercase. Verifying comes before attaching the key to a workspace. That order matters because an attached key can't be removed from the workspace or replaced.